**What `left_click`, `key` and similar computer tools return**

`left_click`, `key`, `type` and all other tools apart from `screenshot`, `zoom` and `cursor_position` share one return rule in the beta computer toolset of the Claude Python and TypeScript SDKs. The driver, your code operating the desktop, returns either nothing or a single line of text. Claude receives a short confirmation like `Clicked.`, and any returned line comes after it as a separate text block. In this TypeScript driver method, `this.display` is your desktop-control object.

```typescript
protected override async left_click(
  ctx: BetaToolsetCallContext,
  input: BetaComputerLeftClickInput
): Promise<void> {
  await this.display.click(input.coordinate, input.text); // Claude reads "Clicked."
}
```